Four token settings make the Claude API reject a request with a fixed thinking budget. A budget of 512 fails because the minimum is 1,024. A budget of 6,000 with `max_tokens` at 6,000 fails unless Claude interleaves thinking between tool calls, because the budget must otherwise be smaller. An interleaved budget fails once it passes the model's context window. A cache pre-warming request fails because `max_tokens: 0` is refused. Each case returns a 400 error under extended thinking, the deprecated `"enabled"` type that uses `budget_tokens`.